# Worked example: reporting a refused AWS role in Claude Tag

An admin has connected an AWS role through Claude Tag's federated agent access, in which Claude presents an identity token to AWS STS to get credentials for the role. In a new thread, Claude reports `injection failed` with HTTP 502. CloudTrail shows an `AssumeRoleWithWebIdentity` event for the role with the error code `AccessDenied`.

The admin checks the trust policy first. Its condition keys start with `identity.anthropic.com/agents:`, the `aud` condition is `StringEquals` on `sts.amazonaws.com`, and the `sub` condition matches the token's subject. The role hasn't been deleted or renamed. With nothing left to fix from those checks, the admin writes to the Anthropic account team. The organization, channel, and time below are made-up sample values.

```text
Organization: Example Co
Channel: #deploys
Time of failing request: 14:32 UTC, 3 March
Error Claude reported: injection failed, HTTP 502
Our record: CloudTrail AssumeRoleWithWebIdentity event, AccessDenied (included below)
```

Each line meets one of the requirements for such a report:

- The first two lines supply the organization name and the channel where the failure happened.
- The timestamp is that of the failing request, and it carries its time zone.
- The error line repeats what Claude reported, HTTP status included. Where an error shows the connection's name, that name goes in the report as well.
- The last line points to the CloudTrail event, which is the record to include when the failing connection is an AWS role.

Claude's identity token appears nowhere in the message, because a token itself must never be sent.